The web search tool is a tool Anthropic provides that a developer can give to Claude when using the Messages API. It can be limited to the sites the developer chooses, so the developer decides where the searches may reach. Setting it up with such a limit is taught in the Claude Academy course "Tool use with the Messages API", which is written for developers whose tool use already works.